**Q: One of our pilot developers signed in to our org from Claude Code and saw `The organization's settings won't apply on this computer`. Did I get something wrong in the Enterprise Admin Console?**

The cause is on the developer's computer. That message means the machine has its own Claude Code managed settings, so it ignores your Enterprise Admin Console settings. Managed settings on a computer can come from a `managed-settings.json` file and its drop-in files, an MDM profile, or a registry policy for Claude Code.

If you planned to remove them, check that the removal was complete, because a single leftover setting is enough to keep the computer ignoring the console. Leave the Claude Desktop configuration profile in place. The developer's own Claude login or API key can also stop working until you finish the removal or they run `claude auth logout`.